# From plan to summary: a survey's stages in the SurveyMonkey plugin for Claude

The Claude marketplace listing for SurveyMonkey describes an integration that covers three jobs: designing surveys, collecting responses and analyzing results. Its tools, the named operations that the plugin offers in Claude, can be lined up against those jobs. Consider a team that wants feedback after an event.

**Stage 1: design.** Eight tools belong to building and editing. Planning is represented by `generate_survey_plan`, and the survey itself by `create_survey` and `update_survey`. The team's survey gains structure through `add_page` and `add_question`. When a draft needs revision, three tools apply to its questions: `edit_question`, `delete_question` and `reorder_questions`.

**Stage 2: collect.** Once the questions are settled, the tool on the collection side is `create_weblink_collector`.

**Stage 3: analyze.** Three tools concern the answers that come back. They are `get_response_count`, `get_responses` and `get_response_summary`, named respectively for the number of responses, the responses themselves and a summary of them. Together with `create_weblink_collector`, they make four tools for collecting and analyzing responses.

According to the listing, this work takes place inside Claude. Its wording is: "Build surveys, analyze responses, and uncover trends in SurveyMonkey—right from Claude. Turn feedback into clear next steps without leaving your workflow." The listing is published at claude.com/marketplace/plugins/surveymonkey.